**Q: Is there a way to see all the telemetry destinations my org has set up through the Claude API?**

Yes. The Claude API has a List Telemetry Destinations endpoint, which you call as `GET /v1/organizations/telemetry_destinations`. It returns your organization's telemetry destinations with the newest ones first.

With no filter, the call lists the organization's destinations in general. If you only care about certain workspaces, the optional `workspace_ids[]` query parameter narrows the list to destinations that cover the workspaces you name. Anthropic's OpenTelemetry export guide explains more about what destinations are.

```bash
curl https://api.anthropic.com/v1/organizations/telemetry_destinations \
    -H 'anthropic-version: 2026-10-21' \
    -H "Authorization: Bearer $ANTHROPIC_API_KEY"
```